**Q: My impression is that NRI sees generative AI mainly as a response to Japan's shortage of workers. Is that fair?**

That is consistent with what Nomura Research Institute (NRI) says in Anthropic's case study, where the firm treats AI as a critical solution for businesses as Japan faces a labor shortage. Takahiko Inaba, Head of AI at NRI, said: "Generative AI can automate routine tasks, enhance productivity of existing workers, and provide 24/7 customer service capabilities—directly supplementing Japan's workforce needs amid the country's growing workforce shortage." The interest builds on long experience, since NRI has researched and developed natural language processing technologies in Japan for customer-facing services for over 20 years.